`Url` is the property of `UrlImageSource` that holds an image's address in the Claude API C# SDK. Assign the `UrlImageSource` to the `Source` of an `ImageBlockParam`, the content block for images, and add that block to the user message's `List<ContentBlockParam>`. The request then refers to the picture by its link rather than by inline base64 data.

```csharp
new ImageBlockParam { Source = new UrlImageSource { Url = "https://example.com/chart.jpg" } }
```